**quote-build's rule on printing documents**

The `quote-build` skill in Anthropic's Claude for Manufacturing plugin tells Claude to print every document it produces in the reply, in full. Saving a copy as Word or Excel as well is fine, but never as `.txt`, and a file in place of the reply is not acceptable. A record handed to another skill is saved and summarised, never pasted as raw YAML. The name on an approval is asked for and never taken from the account. The skill points to `shared/replies.md` for these conventions.